A city recycling hotline sorts residents' messages into categories with an agent on Claude Sonnet 5. Its developer wants to reschedule an effort increase and a new tool to save on prompt-cache re-writes, but needs evidence that sorting quality will hold.

Anthropic's August 2026 triage-agent test on Claude Sonnet 5 tracked accuracy next to cost, with compaction (summarizing the history) triggered at 80,000 tokens. The three August 24 arms covered no changes, changes mid-session, and changes on the first request after the first compaction; each averaged 14.2 of 20 labels. The August 25 arm, which made the changes on the request that triggered compaction, averaged 14.7. With accuracy that close, cost can pick the timing: the request after compaction averaged $0.75 USD per session, against $0.92 USD on the triggering request and $0.95 USD mid-session.